**Why 74 attempts do not count in the Claude Cookbooks latency sweep**

Seventy-four task attempts run for the Claude Cookbooks latency optimization sweep were set aside by rule. Most of them, 67, were dropped because the prompt cache was cold on the attempt's first request. In the remaining 7, a request had been tried again. These two rules were applied to `sweep.jsonl`, the file in `latency_optimization/results` of anthropics/claude-cookbooks whose attempts all ran with prompt caching on.